**How a service's access token reaches the Agent Proxy**

A service's access token is one of the things that a self-hosted Agent Proxy can receive from credentials saved in an organization's settings, alongside static secrets and tokens made from keys. The proxy, used by Claude Code sessions, is given this kind of token for services that the organization signed in to through OAuth, where that sign-in is a Claude Tag bundle credential.